In a crowded café, Luis, a graduate student, talks to Claude very slowly, leaves long gaps, and packs four questions into one breath. The results frustrate him.

A few habits improve Claude's voice mode. Hands-free mode, the default in which Claude listens continuously, works best when Claude detects only one voice, so a quiet space is the right starting point. In the café, Luis should switch to push-to-talk, holding a button while he speaks and releasing it when done. He can drop the slow delivery and artificial pauses, because natural speech is what voice mode is designed to follow. Multi-part questions can go better when asked one at a time. And if an answer heads the wrong way, he simply starts talking, which makes Claude stop and listen.